The Dragonboat plugin for Claude covers two areas that its marketplace listing calls "Strategy and steering" and "Outcomes." Under strategy and steering, the listing says teams can create goals and OKRs (objectives and key results), get updates on progress, and analyze and adjust investments. Under outcomes, it says they can automate outcome tracking, spot opportunities, and spot strategic or investment risks.